**Maintainer's checklist: dating a legacy Claude tool-use project**

When you inherit an undated project built on the Claude API, the features it relies on, or works around, suggest when it was written.

- **Does it use Anthropic-defined computer use tools?** These entered the API on October 22, 2024. They were introduced for the upgraded Claude Sonnet 3.5, which was released on that day.

- **Does it restrict PDF input to the new Claude Sonnet 3.5?** PDF support covered that model from November 1, 2024 and reached all Claude Sonnet 3.5 models on November 13, 2024. A check that excludes other Claude Sonnet 3.5 models may date from the interval.

- **Does it prefill Claude's response in requests that use tools?** Prefilling, where the caller provides the start of the response, was added for tool use on January 15, 2025.

- **Does it set `disable_parallel_tool_use: true` in `tool_choice`?** That option, which holds Claude to at most one tool, appeared on October 3, 2024.

- **Does it track one combined token rate?** The Messages API split its tokens-per-minute limit into input and output limits on November 20, 2024, so a single counter reflects the earlier arrangement.

- **Does it read `anthropic-organization-id`?** This response header, which carries the organization ID for the request's API key, was added on February 10, 2025. That part of the code is at least that recent.

These clues give earliest or likely dates for parts of the code, and different files may come from different months.